Class 6 in the `data-consolidate` mismatch classes of Anthropic's Claude for Manufacturing plugin is the genuine one-sided record, with the rule "report, do not alarm". Examples are a part in the item master with no plan and no production, a machine with no downtime, and a supplier with no purchase orders in the window. The `daily-production-report` skill never counts a genuine one as an exception and shows it on one line in a separate "Checked, nothing wrong" block. The stated reason is that one false alarm makes a supervisor stop reading the rest of the list.